**Where does the "1 paused turn in 20" threshold for Claude's 1-hour prompt cache come from? Is that the exact break-even?**

It sits on the safe side of it. Worked out from token counts, the 1-hour cache breaks even with the 5-minute default at about 1 paused turn in 30 on Claude Sonnet 5.5 and Claude Opus 5.5. Prices put other models in the same range, since every current model shares the same cache-write multipliers and a cache read costs at most a tenth of the input price.

Anthropic tested this on Claude Sonnet 5.5. With 1 turn in 20 following a pause, the two durations cost about the same, within run-to-run variation. With 1 turn in 10, the 5-minute setting cost 54% more. Treat these figures as directional and measure your own workload.